**How to log a client contact with /client-comms-log**

The /client-comms-log skill is part of the legal-clinic plugin for law school clinics in Anthropic's anthropics/claude-for-legal repository. It accepts these arguments:

```
[case-id] [--add (default) | --read | --summary | --patterns]
```

1. **Name the case.** A case ID is required, and the skill tells Claude to prompt for one if it is missing. With no flag, the skill runs in `--add` mode, which logs a new entry.
2. **Give the facts of the contact.** These are the date and time (the default is now), the direction (`in` for client to clinic, `out` for clinic to client), the student's name and the duration or length. The medium is one of `call | email | text | letter | in-person | video | voicemail-left | voicemail-received`.
3. **Identify the client-side party.** This is the client's name, or "third-party: [description]" for opposing counsel, a family member or someone similar.
4. **Describe the substance.** The summary runs 2-4 sentences on what happened and what was substantive. Action items cover what the student owes the client, with a deadline, and what the client owes the student, with expected timing. A follow-up due date is added if applicable, and notes hold things like language used, emotional tone or family dynamic observed.
5. **Confirm.** The skill instructs Claude to display the formatted entry and ask for confirmation first, reasoning that clinic records should be reviewed before they are written, not after.

The entry goes at the top of `~/.claude/plugins/config/claude-for-legal/legal-clinic/client-comms/[case-id]/log.md`. If that file does not exist, the skill creates it with this header:

```markdown
# Communications Log — [case name]

**Case ID:** [case-id]
**Client:** [name]
**Opened:** [YYYY-MM-DD]

Append-only. Most recent at top.

---
```